To see which roles are assigned to a group, a Claude API client can call List Compliance Groups at `GET /v1/compliance/groups` and inspect each group object. The assignments appear as role IDs, such as `rbac_role_01SGBg3kEnZrdsVR2QmyJbvD`, in an array of strings. Parsing code should allow for null in place of that array. The field holding this information is `roles`.